**Q: I turned on prompt caching, but my very first call didn't read anything from the cache. Did I break it?**

Nothing is broken, and that is the expected sequence. When prompt caching is enabled in the Claude API, the first request has nothing stored to draw on, so its job is to write your content to the cache. The benefit arrives with the follow-up requests, which read that content from the cache instead of processing it a second time.

Send another request with identical content while the cache is still alive and you should see a read. By default the cache lives for 5 minutes, and each use of the cached content refreshes that window at no extra cost.